**Will Claude Tag accept `jwt_lifetime_seconds` set to 0 or to 7200?**

Neither works. On an `oauth2_jwt_bearer` credential, where Claude Tag signs a JSON Web Token and exchanges it for an access token, this integer sets how long the JWT is valid and must be from 1 to 3,600. Other values return `400` with no error code. Left out, it defaults to 300. This Python request uses the maximum:

```python
from pathlib import Path
import anthropic

client = anthropic.Anthropic()

credential = client.beta.organization.claude_tag.bundles.credentials.create(
    "capp_011CZkZjLP1cWxj5EtMmdgbq",
    display_name="Customer records",
    allowed_hosts=["crm.example.com"],
    auth={
        "type": "oauth2_jwt_bearer",
        "private_key": Path("private-key.pem").read_text(),
        "token_endpoint": "https://login.example.com/oauth2/token",
        "issuer": "crm-client",
        "audience": "https://login.example.com",
        "jwt_lifetime_seconds": 3600,
    },
)
```

The Claude Tag API is in beta, serves Claude Enterprise organizations only, and needs an Enterprise Admin API key.